**Code review: cache markers in a multi-turn Claude chat (Python SDK)**

A pull request for a chat service on the Claude Messages API adds explicit prompt caching, in which `cache_control` on a content block marks a cache breakpoint. The draft left a marker on every past user message and put none on the system prompt. The reviewer proposed this version.

```python
response = client.messages.create(
    model="claude-opus-5-6",
    max_tokens=1024,
    system=[
        {
            "type": "text",
            "text": "...long system prompt",
            "cache_control": {"type": "ephemeral"},
        }
    ],
    messages=[
        {"role": "user", "content": "Tell me about the solar system."},
        {"role": "assistant", "content": "It consists of eight planets..."},
        {
            "role": "user",
            "content": [
                {"type": "text", "text": "Good to know."},
                {
                    "type": "text",
                    "text": "Tell me more about Mars.",
                    "cache_control": {"type": "ephemeral"},
                },
            ],
        },
    ],
)
```

**Comment 1: mark only the end of the history.** Within `messages`, the breakpoint belongs on the last block of the last message, which here is the Mars question. Repeating this each turn caches the conversation step by step and keeps its context without reprocessing the same text.

**Comment 2: drop the stale markers.** The author worried that unmarking an old block would forfeit its cache entry. It does not. For follow-up messages the API looks up the longest run of blocks cached earlier, and a request sent within 5 minutes still reads those blocks and refreshes their lifetime.

**Comment 3: mark the system message.** A user may go quiet for more than 5 minutes, and the system message may be evicted in that time. With `cache_control` on it, the following request restores it to the cache.

**Comment 4: check usage in testing.** Expect a minimal `input_tokens` for the new user message, the new assistant and user turns under `cache_creation_input_tokens`, and the history through the previous turn under `cache_read_input_tokens`.